**My streaming calls to Claude show trace durations of several seconds. Shouldn't the span stop once the server responds?**

No. When the Claude Python SDK traces a streamed Messages API request with OpenTelemetry, the `anthropic.messages.create` CLIENT span ends when the stream is read to the end or closed. The arrival of response headers doesn't end it. The duration you see is therefore the wall-clock time of the whole response.

For time to first token, read the `gen_ai.response.time_to_first_chunk` attribute on the same span. It gives the seconds from sending the request to the first `content_block_delta` event, which is a thinking delta when extended thinking streams. SDK tracing is in beta, so span names and attributes can change between versions.